**Changing models while keeping quoted evidence**

Suppose an application that answers questions about product manuals moves from `claude-opus-5-6` to `claude-haiku-5-5`. The developer may wonder whether responses will still carry `cited_text`, the passage taken from the manual that backs each statement. They can, because that output comes from the Claude API's citations feature, which the Messages API offers for all models. The choice of model does not determine whether citations are available.